**What's the first thing the job-post-builder skill does when I ask it for help with a hire?**

It gathers information. The job-post-builder skill, part of Anthropic's Small Business plugin in the anthropics/knowledge-work-plugins GitHub repository, opens with Phase 1, a role intake. That step collects everything needed about the role before any research or writing begins. The title, the responsibilities, the qualifications, the location policy, the compensation range and the shape of the interview process are among the things it covers. Expect Claude to ask about the position, or to confirm what you have already said about it, before it researches or drafts anything.